The admin requirement for accepting the Platform Zero Data Retention terms spans organizations linked in Anthropic's Verification Portal: whoever accepts must be an admin of each one. Three platforms are exempt. Linked organizations on Claude Platform on AWS, Claude Models on Google Cloud (Anthropic managed), or Microsoft Foundry don't require that person to be their admin. The acceptance itself happens once, in an organization on the Claude API.